Getting source data into a pitch deck template in an orderly way takes four steps: list what data is available, match it to the template's sections, note where gaps remain, and settle those gaps before populating any slide. Anthropic's Pitch Agent plugin, in the anthropics/financial-services repository on GitHub, lays out this sequence in its pitch-deck skill, where the Content Mapping Reference (`slide-templates.md`) calls it the Content Mapping Workflow.